A startup's finance lead notices that most of the value in her model of a listed competitor comes from the years beyond the forecast, and she wonders how much is too much. That piece is the terminal value, and the whole it contributes to is enterprise value (EV). According to the DCF command in the financial-analysis plugin of Anthropic's anthropics/financial-services repository, terminal value should be 50-70% of EV in a discounted cash flow (DCF) model.

The command tells Claude to check this share after the DCF is complete, as one of four cross-checks. Its sample output shows how a passing result reads, using an illustrative figure:

```
- Terminal Value: 62% of EV (within normal range)
```

She can apply the same test by dividing terminal value by enterprise value and seeing whether the result falls inside the command's 50-70% range.